A developer who holds no credential for the Usage and Cost Analytics API, or whose Claude traffic goes through a cloud platform those reports don't cover, can still build a cost profile by estimating it from the application's request-building code. Teams with full report access have a reason to read that code too. Usage reports give token and dollar totals, while the structure of the requests, such as a manual pasted into every prompt, is visible in the code.